Priya, a backend developer, clones a payments service that a partner team prepared for several coding assistants through one shared instruction file. Claude Code seems unaware of its conventions, and she suspects an old file in a parent folder.

The suspicion is reasonable. Claude Code v2.1.277 and later can read `AGENTS.md` as project instructions, but by default it does so only when none of these three files exists in the working directory or in any directory above it:

* `CLAUDE.md`
* `.claude/CLAUDE.md`
* `CLAUDE.local.md`

If even one is present, Claude reads the `CLAUDE.md` files instead of `AGENTS.md`. Priya should look through her working directory and each parent for those names. She can remove a leftover file she no longer needs, or type `/config` in a terminal session and set **Project instructions** to `claude-md-and-agents-md` so that both kinds load.